**What to keep besides the score**

A results table showing only pass or fail offers little to debug with. For each case and each repetition of it, a Claude API eval should retain all messages exchanged, all tool calls along with what they returned, and any errors raised. What the grader was given and what it produced belong in storage too. Together these make up the full per-case trajectory, and keeping it does more for an eval's debuggability than any other single habit.